The growth-pulse skill in Anthropic's Small Business plugin tells Claude to choose a single revenue source for each pulse and to say which one it chose. QuickBooks wins whenever it is connected. In that case payment processors and storefronts supply channel and product splits only. The stated reason is that summing revenue across these systems double-counts, sometimes by more than double.